**How to look up a Zoom OAuth error code in the Zoom plugin for Claude**

The Zoom plugin is a partner-built Claude plugin kept under `partner-built/zoom-plugin` in Anthropic's `knowledge-work-plugins` GitHub repository. Its README describes it as a plugin for planning, building, and debugging Zoom integrations. The steps below cover the case where a Zoom app returns a numeric OAuth error.

1. Note the error code. The plugin's OAuth skill has a troubleshooting page titled "Scope Issues", stored at `skills/oauth/troubleshooting/scope-issues.md`. That page gives the common Zoom OAuth error codes as a range: 4700-4741.

2. Check whether your code falls in that range. A code such as 4700 or 4741, or any number between them, is among the codes the page calls common. The page itself does not explain what individual codes mean.

3. Open the complete error reference. The "Scope Issues" page points to `../references/oauth-errors.md`, which resolves to the `references/oauth-errors.md` file inside the same OAuth skill, and directs readers to that error reference documentation for specific error details.

4. Use one of the plugin's slash workflows if you want help beyond the lookup. These are explicit commands implemented as skills under `skills/`. The `/debug-zoom` workflow triages a broken Zoom integration. The `/setup-zoom-oauth` workflow chooses the auth model, scopes, and redirect flow for a Zoom app, so it is the one whose stated job includes scope selection.

The two files involved in the lookup sit in sibling folders of the OAuth skill:

```
partner-built/zoom-plugin/skills/oauth/troubleshooting/scope-issues.md
partner-built/zoom-plugin/skills/oauth/references/oauth-errors.md
```